**A conversation about a first hosted agent**

**Priya:** Our Java service runs its own agent loop on the Messages API. I'd like Anthropic to host the agent and its tool execution. Is that possible?

**Tomas:** That describes Claude Managed Agents, which is in beta. The Messages API is the primary surface, for single requests, streaming chat, tool use, batches, prompt caching, structured outputs and custom loops like yours. Managed Agents gives you server-managed stateful agents, with persistent agent configs, per-session sandboxes and tools executed on Anthropic's side.

**Priya:** Does it run on every platform?

**Tomas:** No. The `claude-api` Agent Skill tells Claude which platforms support it. Where it isn't supported, you use the Messages API with tool use.

**Priya:** Suppose ours supports it. Where do I begin?

**Tomas:** Type `/claude-api managed-agents-onboard`. Claude interviews you and walks you through setting up the new agent.

**Priya:** Then I have to write the Java client.

**Tomas:** The skill has language-specific docs for creating persistent agents, starting sessions, streaming events and handling tool confirmations. Ask about its client patterns as well. They cover reconnecting to a stream losslessly, the `processed_at` queued/processed gate, interrupts, file-mount pitfalls and credential handling.

**Priya:** And before launch, can Claude look over the configuration?

**Tomas:** Run `/claude-api managed-agents-secure`. It checks the agent's settings against the guide called "Secure your Managed Agents deployment". That subcommand belongs to the skill bundled with Claude Code, so run it there.

**Priya:** Will it alter my agent?

**Tomas:** It won't. The check is read-only.